An engineer on a recipe-sharing web app pastes test failures into a chat window, applies the suggested fix by hand, rebuilds and commits. He wants an agent that carries out this loop over a long session.

The Claude bash tool (`bash_20250124`) suits the job. Claude returns a `tool_use` block naming a command, the application runs it in its own persistent shell, and the output goes back in a `tool_result` block. Typical development commands cover tests, builds and version control:

```bash
pytest && coverage report
npm install && npm run build
git status && git add . && git commit -m "message"
```

The first line runs the tests and reports coverage, the second builds the project, and the third commits the work. In long-running agent workflows, Git can also act as a checkpoint-and-recovery mechanism. Since the application runs whatever Claude requests, the shell belongs in an isolated container or virtual machine.